Ninety days is the age past which open issues get reviewed in a sample upkeep routine for Claude Code Action. The same routine has Claude look for outdated dependencies in package.json, run `npm audit` to scan for security vulnerabilities, search recent commits for TODO comments and confirm that the examples in README.md still work. These five tasks form the example prompt of the `Weekly Maintenance` workflow in the solutions guide of anthropics/claude-code-action.